The QuickDesign skill tells Claude to always show the duration and cost math when it presents a video plan: word count, total seconds, number of segments, and seconds and credits for each segment. Its template reads:

> "Script: 47 words → ~24s total speech → 2 segments. Seg 1: 24 words / 12s (480cr). Seg 2: 23 words / 12s (480cr). Total Seedance: 960cr. OK to proceed, or want to adjust duration / pacing?"

Here "cr" means credits. The user can then override the plan before any credit is spent.